A team admin approved a request two minutes ago and sees nothing happening. He also wants to know how to halt a build that has already begun.

Both answers lie in the five GitHub Actions workflows of anthropics/riv2025-long-horizon-coding-agent-demo, the archived re:Invent 2025 coding agent. `issue-poller.yml` is a cron job that finds approved issues every 5 minutes, so a short wait is expected. `agent-builder.yml` then invokes the AgentCore session, and the Boto3 script `.github/scripts/invoke_agent.py` is what starts it. To stop a run he closes the issue, because `stop-agent-on-close.yml` kills the session when the issue is closed. The other two workflows handle deployment: `deploy-preview.yml` builds and deploys to CloudFront on push, and `deploy-infrastructure.yml` deploys CDK stack changes.